WooCommerce Customer Support by Chatway has a stated limit on what it can reach. The Claude marketplace listing for the plugin says: "Works with Chatway conversations without direct access to live orders." The plugin drafts replies to order, shipping and refund questions, but its working material is the conversations held in Chatway, and it has no direct link to live orders.